Tomasz, who keeps the books for a furniture workshop, built a materials tracker in Claude and now wants to do heavier analysis than the grid seems to allow. He wonders where to take the file.

At its beta launch on November 10, 2026, Claude Sheets, the spreadsheet that Claude builds and edits with a user, had simple spreadsheet functionality, and Anthropic said it was working on adding more. For the full functionality of Excel, Anthropic pointed to two routes: export the file to .xlsx or CSV, or use Claude for Excel.

Tomasz can export his tracker as .xlsx and carry on in Excel. If the workshop organizes its jobs elsewhere, work from Claude Sheets can also continue in partner tools including Airtable, Asana, monday.com, and Smartsheet.